# How to review and test an MCP server with the mcp-builder skill

Phase 3 of the mcp-builder skill, Review and Test, tells Claude how to check an MCP (Model Context Protocol) server after the code is written. The skill is part of Anthropic's anthropics/skills repository on GitHub.

**Step 1: Read the code for quality.** Four questions guide the review:

- Is any code duplicated, against the DRY principle?
- Are errors handled consistently?
- Is type coverage full?
- Are the tool descriptions clear?

For the last question, Phase 2 of the skill states what a description should contain: a concise summary of what the tool does, descriptions of its parameters, and the schema of its return type.

**Step 2, for a TypeScript server: build and inspect.** Verify that the project compiles:

```
npm run build
```

If the project uses v2 of the TypeScript SDK (`@modelcontextprotocol/server`), run the self-check script from the skill's v2 guide against the built server. That instruction applies to v2 projects. Test the server with MCP Inspector:

```
npx @modelcontextprotocol/inspector
```

**Step 2, for a Python server: check syntax and inspect.** Verify the syntax of the server file:

```
python -m py_compile your_server.py
```

After that, test with MCP Inspector, the same tool that the skill names for TypeScript.

**Step 3: Go deeper where needed.** The skill points to its language-specific guides for detailed testing approaches and quality checklists.